A computer science student choosing what to study asks whether people will still be typing out programs by hand later in her career. One prediction comes from Tomas Reimers, co-founder of Graphite, a company whose AI code reviewer uses Claude. In Anthropic's case study on Graphite he said: “Our belief here at Graphite is 10 years from now, individuals aren’t going to write software. LLMs will write the majority of the code, and they’ll be guided by or collaborate with humans who connect their product to the outside world.” LLMs are large language models. This is Graphite's forecast as Reimers stated it, and in it humans keep the role of guiding the models and linking products to the world.